**Showing UTC times during an on-call shift**

During night shifts, Tomasz compares his Claude Code session with server logs that are written in UTC, and he has been converting hours on a sticky note.

One of the presets of Claude Code's `timeFormat` setting (v2.1.257 or later) removes that step. He runs `/config` and sets **Time format**. The presets are:

- `"auto"`: the same as leaving the key unset. Each time keeps its built-in format, which follows the locale on the turn duration message.
- `"12-hour"`: a 12-hour clock.
- `"24-hour"`: a 24-hour clock.
- `"24-hour-utc"`: a 24-hour clock in UTC, with `Z` after the minutes, as in `18:05Z`.

Tomasz wants the last one. In a settings file it looks like this:

```json
{
  "timeFormat": "24-hour-utc"
}
```

With this preset, Claude Code ignores the `timeZone` setting, so any zone he configured there has no effect.